The leaf index of an Access Transparency event, served as `transparency_log_leaf_index` on the Compliance API Activity Feed, names a position in your organization's transparency log (beta), an append-only signed record of those events. Having the field does not prove that the event was committed at that position. That takes a separate check of an inclusion proof from `GET /v1/compliance/transparency_log/inclusion?leaf_index={index}`. The number is assigned as the event is appended, and it is not among the fields that form the leaf, which is the event's entry in the log.